Before booking an afternoon to connect a recipe app's meal-planning backend to Claude using its Idira identity, the developer wants a list of what to ask colleagues for.

Connecting Idira Secure Workload Access (SWA) to the Claude API through Workload Identity Federation has these prerequisites:

- An SWA trust domain must exist, with a node group that assigns the workload a SPIFFE ID.
- The SWA Agent must be running on the host where the workload runs.
- The person doing the setup needs permission to create service accounts, federation issuers and federation rules in the Claude Console.
- The trust domain's `jwt.token_ttl` must be `3600` seconds or less.

The first two give the backend an identity and a place to fetch its JWT-SVID, the short-lived token carrying the SPIFFE ID. The Console permission covers the three resources that the workload needs on Claude Platform.